**`claude_tag_user_ids[]` filter**

`claude_tag_user_ids[]` narrows `GET /v1/organizations/analytics/user_usage_report`, the legacy Claude API per-user token report for Claude Enterprise organizations, to Claude Tag (Claude in Slack) usage attributed to specific Slack users. The values are Slack user IDs such as `U0123ABCDEF`; claude.ai user IDs are the wrong identifier here. Two kinds of usage never match: usage that is not Claude Tag, and Claude Tag usage that is not attributed to a single user.

```
GET /v1/organizations/analytics/user_usage_report?starting_at=2026-03-01T00:00:00Z&claude_tag_user_ids[]=U0123ABCDEF
```